On Monday morning, an operations lead at a game studio finds that the process running his team's Claude Code cloud sessions is gone. It had run all weekend, and he wonders whether something broke.

The process is a runner in a Claude Code self-hosted environment (public beta, Team and Enterprise plans), and runners exit in the course of ordinary work. A normal exit has one of three causes: the runner finished its sessions and drained, it reached its retire time, or it was told to stop. These exits differ from a failed start, where the runner exits seconds after starting.

After a normal exit, he should restart the runner so that the environment has capacity again, and configure a supervisor to do so whenever it exits. The exception is an on-demand runner, which must not be restarted, because its work order is single-use.